**Worked Example: Planning a Weekend Outing with Fever Event Discovery**

Suppose a traveler will spend a weekend in another city and wants to find something to attend. Fever Event Discovery, a listing in the Claude marketplace, is built around this kind of task, and its listing describes three stages that map onto the traveler's steps.

**Step 1: Search.** According to the listing, events can be searched by city, date, location, or keyword. The traveler would name the destination city and the weekend dates. If the traveler already knows the kind of event wanted, a keyword narrows things further. The listing says the search covers concerts, shows, festivals, immersive experiences, and more.

**Step 2: Filter.** A city on a weekend may have many events. The listing names four filters: popularity, price, rating, and proximity. A traveler staying near a particular neighborhood could filter by proximity, while one watching spending could filter by price.

**Step 3: Read the details.** Once a few candidates remain, the listing says Fever Event Discovery provides event details including schedules, venues, ratings, and pricing. The schedule tells the traveler whether an event fits the weekend, the venue shows where it takes place, and the rating and pricing help in choosing between two options that both fit.

Each capability in these steps is the listing's own description of what Fever Event Discovery does.